**Who separates the unfinished block in a paused stream?**

The answer depends on how the Claude API stream is consumed. An application with its own event parser does the separation itself: it watches each `content_block_stop` for `"incomplete": true` and keeps that block away from the complete ones. An application built on the SDK's streaming helpers finds the work done, since the helpers take the block out of `content`. This matters in the Resumable Messages beta because the stream never populates the list that the helpers move the block into, `incomplete_content`.